**Q: Where can I see how Anthropic gets the keys it uses to verify signatures on tokens from our identity provider?**

Look at the `jwks` attribute of the `anthropic_federation_issuer` data source in the Anthropic Terraform provider. JWKS stands for JSON Web Key Set, and this read-only attribute describes how signing keys are obtained for signature verification. It does so through one of three nested blocks: `discovery`, `explicit_url` or `inline`.

```hcl
data "anthropic_federation_issuer" "example" {
  federation_issuer_id = var.federation_issuer_id
}

output "issuer_jwks" {
  value = data.anthropic_federation_issuer.example.jwks
}
```

All three nested blocks are read-only as well, so the data source reports the arrangement in place for the issuer and does not change it.